`Monitor` is a Claude Code built-in tool that runs a command in the background and feeds each line of its output back to Claude. This lets Claude react in the middle of a conversation to log entries, file changes, or polled status. `Monitor` can also open a WebSocket, in which case every incoming message is treated as an event.